The `messages` list of a `client.messages.create` call needs three turns to carry both a pre-fetched and a tool-returned `search_result`. In the Anthropic Python SDK:

```python
from anthropic import Anthropic
from anthropic.types import (
    SearchResultBlockParam,
    TextBlockParam,
    ToolResultBlockParam,
    ToolUseBlockParam,
)

client = Anthropic()

knowledge_base_tool = {
    "name": "search_knowledge_base",
    "description": "Search the company knowledge base for information",
    "input_schema": {
        "type": "object",
        "properties": {"query": {"type": "string", "description": "The search query"}},
        "required": ["query"],
    },
}

response = client.messages.create(
    model="claude-opus-5-6",
    max_tokens=1024,
    tools=[knowledge_base_tool],
    messages=[
        {
            "role": "user",
            "content": [
                SearchResultBlockParam(
                    type="search_result",
                    source="https://docs.company.com/overview",
                    title="Product Overview",
                    content=[TextBlockParam(type="text", text="Acme Dashboard is a monitoring tool for distributed systems.")],
                    citations={"enabled": True},
                ),
                TextBlockParam(type="text", text="What does Acme Dashboard do, and what plans is it available on?"),
            ],
        },
        {
            "role": "assistant",
            "content": [
                ToolUseBlockParam(
                    type="tool_use",
                    id="toolu_01A09q90qw90lq917835lq9",
                    name="search_knowledge_base",
                    input={"query": "Acme Dashboard pricing plans"},
                ),
            ],
        },
        {
            "role": "user",
            "content": [
                ToolResultBlockParam(
                    type="tool_result",
                    tool_use_id="toolu_01A09q90qw90lq917835lq9",
                    content=[
                        SearchResultBlockParam(
                            type="search_result",
                            source="https://docs.company.com/pricing",
                            title="Pricing Plans",
                            content=[TextBlockParam(type="text", text="Acme Dashboard is available on the Starter and Enterprise plans.")],
                            citations={"enabled": True},
                        )
                    ],
                )
            ],
        },
    ],
)
```

The custom tool is passed in `tools`, and `tool_use_id` repeats the `id` of the `tool_use` block. Both results enable citations, because mixing citation settings within a request causes an error.